**Q: I built a handy subagent in `~/.claude/agents/` that really only makes sense for our team's repo. My teammates don't see it in Claude Code. Where should it live?**

Move the file into the repository's `.claude/agents/` directory. Files in `~/.claude/agents/` are user subagents: they're personal and available in all of your own projects. Files in `.claude/agents/` are project subagents, the ideal fit for a subagent specific to one codebase.

After the move, the subagent is scoped to that one project instead of every project on your machine. Check the file into version control so that your teammates can use it and improve it together with you. Keep `~/.claude/agents/` for subagents you want for yourself everywhere.